**Three agents deep: whose fetch cap applies?**

*In a Claude Managed Agents multiagent session, my coordinator sets `max_content_tokens` to 50000, a roster agent sets 10000, and the agent it calls sets nothing. What does the last one get?*

It gets 10000, its caller's value. `max_content_tokens` (the `web_fetch` cap on fetched text entering context) and `user_location` (which applies to `web_search`) are not combined across agents, unlike the domain lists. One value is chosen in this order:

1. the agent's own value
2. the calling agent's value
3. the coordinator's value

Had the last agent set its own cap, that number would apply whether higher or lower, and 50000 would apply only if neither it nor its caller set one. Roster entries of `{"type": "self"}` follow the coordinator.